**Refused writes and extra prompts around sign-in data**

A file tool that declines to write, or a Bash command that now triggers a permission question, can point to the same cause in Claude Code: the target is a sign-in file. In version 2.1.326, released November 16, 2026, file tools began refusing writes to Claude Code's sign-in files, and more Bash commands that reach them began requiring a prompt first. An example of such a file is `.credentials.json`.